**Design note: nullable columns for Claude Code compliance activities**

We store activities from the Compliance API feed (`GET /v1/compliance/activities`) in a table. Several optional fields go missing for defined reasons, so their columns accept null and receive no default value.

**`role`.** On `claude_code_security_scan_project_member_updated`, the activity for access changes on a Claude Code Security scan project, this field gives the role granted to the member: full, view_triage, or view. Revocations omit it. Defaulting the column to view would display a grant that never happened.

**`access_via`.** The same activity uses this field to explain the actor's authority to make the change. We keep the raw value and display these meanings:

| Value | The actor was authorized as or through |
|---|---|
| `"owner"` | the scan project's owner |
| `"member"` | an individually added member |
| `"organization_share"` | the project being shared with the actor's organization |
| `"organization_admin"` | an administrator of the organization's security scanning |
| `"organization_capability"` | an all-projects capability, such as "Manage all projects", that applies to every project in their workspace |

The sixth value, `"unspecified"`, is stored as received and kept distinct from null. Null can have two explanations: no project relationship was involved (an automated change is one example), or the event was recorded before the field was introduced. The interface therefore shows "not recorded" and does not guess between them.

**`previous_display_name`.** This field belongs to `claude_code_runner_pool_updated`, which records an update to a self-hosted runner pool's settings. The activity supplies `runner_pool_id` and the post-update `display_name`. The previous name is left out when it was unchanged or when the old value was unavailable, so we show a rename only when the field is present.